Hana's approval code waves through any action when no page address is available, reasoning that a blank tab is harmless. A colleague also reports approving an action for one page and seeing it happen on another.

Both come from misreading `ctx.tabURL` in the `confirm` callback of the browser toolset (`browser_toolset_20260801`, a beta helper in the Anthropic TypeScript SDK). `confirm` approves or refuses each call, and `ctx.tabURL` is the target tab's URL in the driver's last report. The page may have moved since that report, and an approved call runs wherever the tab is by then.

A value of `undefined` occurs on the first call, or for a tab the report does not list. It means the page is unknown, not that the tab is empty. Hana removes the shortcut and labels that case honestly:

```ts
const page = ctx.tabURL ? shown(ctx.tabURL) : 'an unknown page'; // shown() escapes invisible characters
```